**In my Claude Code agent team, the lead got an error about failing to write a "plan approval". Does that mean the teammate's plan was lost?**

No, what went undelivered is the lead's decision approving the teammate's plan. Claude Code agent teams use structured protocol messages, and four of them share one error format when the mailbox write fails: plan approval, plan rejection, shutdown request, and shutdown rejection.

```text
Failed to write the <message> to <name>'s inbox — nothing was sent
```

The `<message>` slot tells you which one failed, and `<name>` is the recipient who got nothing. A teammate's plan submission is a separate message, the `plan approval request`, with its own error text. Ask the sender to resend; if it keeps failing, check free disk space and that `~/.claude/teams` is writable by your user.